## Why a model-driven browser needs seven defenses

A web page that a model visits can influence what the model does next. It may try to reach internal services through the browser, extract files from the host, or cause an action with real consequences. Only a throwaway profile is suitable until seven defenses are all present: a URL check (`urlPolicy`), request interception inside the driver, egress rules, a file check (`filePolicy`, or else `file_upload` kept off), approval through `confirm`, an isolated browser, and distrust of whatever pages return. This checklist applies to drivers for `browser_toolset_20260801`, the beta browser toolset of the Anthropic TypeScript SDK.